**I figured setting methods to null on a Claude Tag allow rule would default to safe, read-only verbs. Does it?**

It does the opposite. In the Claude API's beta Update Bundle Domain request, a null `match.methods` covers every HTTP method, and that includes `POST` and `DELETE`.

If the network rule should cover only certain methods, name them. The accepted values are `"GET"`, `"HEAD"`, `"POST"`, `"PUT"`, `"PATCH"`, `"DELETE"`, and `"OPTIONS"`. For example:

```json
{
  "match": {
    "methods": ["GET", "HEAD", "OPTIONS"]
  }
}
```

The array is taken as the whole list of methods. Null is also different from omitting the field, since leaving `methods` out keeps the rule's current value unchanged.